A department head has asked staff to show what professional development they finished this term. One language tutor plans to take a screenshot of her quiz result and paste it into an email, though a picture of a screen is hard for anyone to confirm. Because her course was AI Fluency for educators on Claude Academy, she has a better option. When a learner passes the course's final quiz, which takes a score of 80% or higher, a completion badge is added to that learner's account. The tutor can view the badge there and share a verifiable link to it. She sends her department head that link in place of the screenshot. The badge appears only once the quiz has been passed.